**If I add a JSON schema to my Claude API requests, am I still guaranteed a retry on another model when one gets refused?**

There's no such guarantee. A request that carries a schema, through structured outputs or strict tool use, can in some cases get a refusal with no fallback attempt. Fallback is the step that sends a request to another model after a safety classifier declines it.

Your extraction or tool-calling code should therefore be ready for a refused response even when fallback is set. The status is HTTP 200, and the content may be empty or partial. Test `stop_reason` for the value `refusal` before you parse anything against the schema, and discard partial output when you find it.